An operations manager at a furniture maker has four jobs to hand out this quarter: a brand campaign, a mobile app, new packaging artwork, and help with the office network. He wonders whether each job needs its own directory or whether one place covers them all.

Clutch.co, which is listed in the Claude marketplace, says that its coverage spans "marketing, development, design, IT services, and more." His four jobs match the four named fields: the campaign is marketing, the app is development, the packaging is design, and the network is IT services. According to Clutch, the offering helps users find, compare, and hire agencies and consultants, so it addresses both the search and the choice among candidates. He can add it with the "Add to Claude" button on the Clutch.co listing.